`checkout` is an optional field on a `github_repository` resource in Claude Managed Agents (beta) that selects which state of the repo the session starts from. It has two forms: `{type: "branch", name: "..."}` names a branch, and `{type: "commit", sha: "..."}` names a commit. Without `checkout`, the repository's default branch is used. A TypeScript entry that selects `main`:

```ts
{
  type: 'github_repository',
  url: 'https://github.com/owner/repo',
  authorization_token: process.env.GITHUB_TOKEN,
  checkout: { type: 'branch', name: 'main' },
}
```